A 300-token prompt is too short to cache on Claude Sonnet 5.5, while a 2,000-token prompt is long enough. The dividing line sits at 512 tokens. That number is the minimum cacheable prompt length for prompt caching on Claude Sonnet 5.5, so a developer who plans to cache a prompt on this model should confirm that it reaches 512 tokens.